# Design note: limiting what Claude Desktop keeps on a device

Cached configuration and old chats are controlled by separate Claude Desktop keys, set from different places and with different side effects.

**Cached configuration.** `disableLocalConfigCache` is labeled "Keep only your organization ID and restrictions on disk", which describes what survives between launches. The organization's name and anything it has allowed are not kept. The key is a boolean, off by default, available since version 2.7032.0. A copy written before the key was enabled is cut down at the next launch that reaches the Admin Console. The Enterprise Admin Console is the sole place to set it, so a design that delivers it through an MDM (device management) profile, the local configuration file or a bootstrap server has no effect.

The cost is in diagnostics: crash reporting does not start on devices where the key is on. The key does not stop all diagnostic traffic, however. Error stack traces and performance timings are still sent from those devices unless `disableEssentialTelemetry` is also on.

**Old chats.** `chatSessionRetentionDays` takes a number of days from 1 to 3,650 and removes chats, files included, that have seen no activity for that long. It works only in third-party mode and requires version 1.52386.0 or later. Projects and memory are left alone. With the key unset, or holding an unreadable value, no chat is deleted.

**Exemptions.** People are excluded from deletion through their own configuration, where all three periods are set to 3650 days. The three keys are `chatSessionRetentionDays`, `taskSessionRetentionDays` for tasks and `codeSessionRetentionDays` for Code sessions.